Several agents running at once can return answers that contradict each other, and without a plan there is no way to settle the disagreement. To avoid that outcome, a team should decide how results will be combined before it builds the parallel agents. The options might be a majority vote, an average of confidence scores, or deferring to whichever agent is most specialized. This is Anthropic's pro tip for parallel workflows in its March 5, 2026 article "Common workflow patterns for AI agents—and when to use them."